An IT administrator named Priya supports three groups of Claude Code users: a Team plan on Macs, the same plan on native Windows, and contractors who sign in with a Claude Console API key. She wants all of them to have Claude Code draft the list of infrastructure that auto mode's classifier should trust, and she needs to know which version to require.

The command is `/auto-mode-setup`, available on Pro, Max, Ultra, Team, and Enterprise plans and with a Claude Console API key. Its minimum version varies:

* Pro, Max, Ultra, or Team: v2.1.228 or later
* Pro, Max, Ultra, or Team on native Windows: v2.1.233 or later
* Enterprise plan or Claude Console API key: v2.1.283 or later

Her Mac users therefore need v2.1.228, her Windows users v2.1.233, and the contractors v2.1.283. Running `claude --version` in a shell shows what each machine has.